`max_tokens_to_sample` in Python code is a sign of the Text Completions API, which version 1.x of the `anthropic` Python SDK no longer includes. Three other strings point to the same API: `completions.create`, `HUMAN_PROMPT` and `AI_PROMPT`. A project upgrading from 0.x searches for all four, then edits the matches that are SDK call sites, tests or documentation snippets and leaves unrelated uses of the same names untouched.